A librarian in a small town runs evening classes for adults, and people keep asking her where they can learn to work with AI tools. She wants to point them to something Anthropic itself built, and she wants to know the thinking behind it before she recommends it.

Anthropic explained that thinking in "Anthropic's approach to teaching and learning AI," a post published on August 20, 2026. The post covers two things: why Anthropic was launching Claude Academy, and how the company's own approach to teaching and learning influenced its development. Claude Academy gives users the educational tools they need to learn how to use AI effectively. Anthropic described it as its way of designing and scaling AI instruction to millions of learners worldwide. The librarian can read the post first and then send her students to academy.claude.com.